**Claude's text is ready, but there's an awkward silence before the audio exists. Can the speech side stream too?**

It can. The Claude Cookbook's Python notebook "Low latency voice assistant with ElevenLabs" shortens that silence by calling `text_to_speech.stream` with the `eleven_turbo_v2_5` model, which yields audio in chunks:

```python
import io

audio_buffer = io.BytesIO()
audio_generator = elevenlabs_client.text_to_speech.stream(
    voice_id=VOICE_ID,
    output_format="mp3_44100_128",
    text=claude_full_response,
    model_id="eleven_turbo_v2_5",
)
for chunk in audio_generator:
    audio_buffer.write(chunk)
```

`claude_full_response` is Claude's finished reply as a string, `VOICE_ID` identifies the ElevenLabs voice, and `elevenlabs_client` is an `elevenlabs.ElevenLabs` client. In the notebook's sample run, the first audio chunk showed up after 0.39 seconds. In this version the audio output streams, but the complete text is still supplied up front.